**Does every employee at my customer's company have to approve our Claude Platform OAuth billing connection one by one? How do I say which customer it's for?**

An administrator approves the connection for the whole organization. That's the meaning of `connection_type=organization_shared`, one of three parameters that describe the connection in your pushed authorization request (PAR):

```json
{
  "connection_type": "organization_shared",
  "connection_auth_target": "platform",
  "user_profile_id": "PROFILE_ID_FOR_THIS_CUSTOMER"
}
```

`connection_auth_target=platform` routes the connection's requests to the owner of the OAuth app. `user_profile_id` answers your second question: it's the ID of a user profile that represents the customer. That profile lives in your own organization, and it must not be archived. Claude Platform OAuth is in beta, so these parameters can change.